# When money comes back: refunds around the Claude Team plan

Two events involving the Claude Team plan lead people to expect a refund, and only one of them produces it.

The first is removing a member. On the Team plan this generates no credit and no refund. The seat stays on the plan and becomes available for someone else. Changes in the other direction have an immediate cost: adding members or upgrading seats during a billing cycle triggers a prorated charge right away.

The second is an in-place upgrade from an individual Claude Pro, Max, or Ultra subscription to Team. Here a refund does follow, and its route depends on the seller. A subscription bought directly from Anthropic is cancelled automatically, and the subscriber gets a prorated refund for the part of the billing period left unused. Anthropic issues it about 24 hours after the Team payment goes through, although some banks need several more business days to display it on a statement.

With a Google Play purchase, Anthropic asks Google Play to cancel the subscription and to refund the remaining time. One to two weeks is the usual wait. The subscriber should check Google Play and cancel there if the plan still shows as active. Subscriptions from the Apple App Store follow a different in-place upgrade process.

Credits are part of the settlement as well. During an in-place upgrade from Pro, Max, or Ultra, any unused credits that were bought directly from Anthropic are refunded.